`Application.onCreate` is where an Android app initializes the Zoom Contact Center SDK, according to the Android SDK lifecycle guide in the partner-built Zoom plugin in Anthropic's knowledge-work-plugins GitHub repository. The guide says this initialization happens once. It lists one more startup step, which is optional: the app can set or update the context user name before it launches a channel such as chat or video.

```
Application.onCreate
```